Each quarter, a consultant reviews model upgrades for clients who run Claude on Amazon Bedrock. One client's code-review tool uses Claude Opus 5.5, and the consultant is writing the checklist that decides whether to change the model to Claude Opus 5.6. He wants to know what should hold the upgrade back.

The deciding question is whether the client needs zero data retention. If it does, the tool stays on Claude Opus 5.5 until the client's AWS or Anthropic account team confirms the account. Claude Opus 5.6 is a Covered Model, which means 30-day retention is required unless the customer qualifies otherwise. For an unconfirmed account, Claude Opus 5.6 runs only in a mode that retains prompts and responses, and Bedrock rejects requests to it when retention is off.

In practice, the configuration keeps an ID such as `global.anthropic.claude-opus-5-5` and changes to `global.anthropic.claude-opus-5-6` only after that confirmation arrives.